# Code review: summarizing a project from the Claude Compliance API

This Python function receives `project`, the parsed JSON response of the Claude Compliance API call `GET /v1/compliance/apps/projects/{project_id}`.

```python
def summarize(project):
    kind = "sessions" if project["id"].startswith("chan_") else "chats"
    org = project["organization_id"]
    creator = project["user"]["email_address"]
    return kind, org, creator
```

**Comment 1: the prefix check has to go.** A project's `id` is opaque. More than one prefix is in use, including `claude_proj_` and `chan_`, and the identifier is meant to be compared only as a whole string. The field that gives a project's kind is the boolean `is_coordinated`: true means that the project's conversations are remote sessions, and false means that they are chats.

**Comment 2: the organization field is deprecated.** `organization_id`, the tagged organization ID, is marked deprecated. The response also carries `organization_uuid`, the UUID of the organization that the project belongs to, so the function should read that one.

**Comment 3: the creator lookup can crash.** When present, `user` is an object with the creator's `id` (a tagged ID) and `email_address`. It is null in two cases: the creator's account has been deleted, or the creator is no longer a member of an organization that the key may read. Indexing into a null `user` raises an exception.

The revised version addresses all three comments:

```python
def summarize(project):
    kind = "remote sessions" if project["is_coordinated"] else "chats"
    org = project["organization_uuid"]
    user = project["user"]
    creator = user["email_address"] if user is not None else None
    return kind, org, creator
```